**Confirming that no access token rides in Claude's Office sign-in redirects**

To confirm that Claude's Office add-ins put no access token in a redirect URL, record a network capture on a test machine and look for an `access_token` parameter; there is none. What shows up instead depends on the flow. A query string with `admin_consent` and `tenant` marks Microsoft admin consent, and one with `code` and `state` marks an authorization-code sign-in. Admin consent and Google sign-in for Vertex AI land on `pivot.claude.ai/auth/callback`, while authorizing an MCP connector sends its `code` and `state` to `pivot.claude.ai/auth/gateway-callback`.